Several credentials can be available at once to the beta Python client for Claude Platform on AWS, and a fixed order settles which is used. Constructor arguments come first: `api_key` (bearer header), then the pair `aws_access_key` and `aws_secret_key` (AWS SigV4 request signing), then `aws_profile` (SigV4 through a named profile). With none of those, `AnthropicAWS` turns to the `ANTHROPIC_AWS_API_KEY` environment variable as a bearer header, and only afterward to the default AWS credential provider chain with SigV4. This ordering is the client's credential precedence.

```python
from anthropic import AnthropicAWS

# The profile is used even if ANTHROPIC_AWS_API_KEY is set
client = AnthropicAWS(aws_profile="dev", aws_region="us-west-2")
```